**Q: Each turn, my agent loop adds a note like "3 steps left." Will I pay for every stale note forever, or wreck my cache getting rid of them?**

Turn-scoped system messages avoid both. They entered beta on September 1, 2026 under the `mid-conversation-system-clear-at-2026-08-21` header. Send the note as a mid-conversation `role: "system"` message and set this field on it:

```
clear_at: "next_user_message"
```

The message renders for the current turn only. Afterwards it remains in the history at no token cost. Per-turn reminders sent this way don't accumulate, and they invalidate neither the prompt cache nor later thinking blocks.